A team runs two translation agents, one in Python and one in TypeScript, and their lead wants both to log everything available when Claude Code reports a failure of its own. He expected the handlers to mirror each other.

They differ. In the Claude Agent SDK, both languages use the message `Claude Code returned an error result: <the CLI's own error report>` when the Claude Code CLI reports an error result before exiting. Python raises it as a `ResultError`, whose `data` attribute carries the full error result:

```python
try:
    ...  # code that runs the agent
except ResultError as error:
    print(error.data)
```

Before `claude-agent-sdk` 0.2.140, Python raised a plain `Exception` here.

TypeScript rejects the message loop with a plain `Error` carrying the same message shape, so that handler reads the report from the text after the colon.